**When `add_results` skips a progress update**

`add_results` writes tool results into `messages` in the sample Python async tool loop for the Claude Messages API. If you extend it for progress updates (new output from a running call), it may skip one. The loop then keeps that update's output and sends no request. Make the skip decision only after `add_response`. While the loop holds a wait call, leaving it unanswered until a result arrives, Claude's response isn't stored yet, so this dictionary still has the results from before that response:

```python
last_results: dict[str, ToolResultBlockParam] = {}
```